Auto mode is the Claude Code permission mode in which a classifier model reviews Claude's actions in place of you. Starting with Claude Code v2.1.283, it is the built-in starting permission mode for interactive terminal and VS Code sessions. Versions before v2.1.283 make it the built-in starting mode only for users on the Pro, Max, Ultra, and Team plans. Surfaces and settings can change which mode a session starts in.